**Glossary: terms you meet when using Claude user profiles through a cloud platform**

**User profile ID.** The identifier, such as `uprof_011CZkZCu8hGbp5mYRQgUmz9`, that a request to Claude carries so that the request is attributed to one of your end customers.

**Platform-dependent setup.** Reaching Claude through a cloud platform changes three things about user profiles. The platform decides which organization stores them, what has to be linked to that organization in advance, and which part of each request holds the ID.

**Organization that holds the profiles.** For Amazon Bedrock, Microsoft Foundry and Claude Models on Google Cloud (Google managed), this is an Anthropic organization on some other platform, usually the Claude API. You use its credentials to manage profiles and for nothing else. Requests to Claude are still authenticated with the cloud platform's credentials.

**Access type.** A user profile setting with the values `application` and `passthrough`. Both values work on Claude Models on Google Cloud (Google managed), and both work on Amazon Bedrock.

**`bedrock-mantle`.** The short name for Claude in Amazon Bedrock. User profiles work there.

**`bedrock-runtime`.** The short name for Claude on Amazon Bedrock. User profiles work there with three kinds of call: the Messages API, `InvokeModel` and `Converse`. Streaming versions of these calls are covered too.

**Batch inference job.** A kind of Amazon Bedrock workload that should be submitted with no user profile ID.

**Unattributed request.** A request that isn't tied to any end customer. On Amazon Bedrock, every request sent without the ID falls in this group, which includes batch inference jobs.